**Building the Google Cloud address for review notices**

On Google Cloud (Anthropic managed), a request for Anthropic's compliance review notices puts both the project and the location into the URL path. The path opens with `/v1/projects/` and the project, continues with `/locations/global`, then `/claudeOrganization/invoke`, and closes with `/v1/compliance/review/notices`. Joined to the host `claude.googleapis.com`, these parts form the address of the beta List Review Notices endpoint:

```
https://claude.googleapis.com/v1/projects/$ANTHROPIC_GOOGLE_CLOUD_PROJECT/locations/global/claudeOrganization/invoke/v1/compliance/review/notices
```